After a long afternoon of chatting with Claude on his phone and coding alongside it in his editor, a game developer on Claude Pro hits his plan's usage limit. He still has an untouched $20 monthly balance and expects it to keep the conversation going.

That balance is the monthly Agent SDK credit, available starting June 15, 2026, and it can't pay for these activities. The credit doesn't apply to interactive Claude Code in the terminal or IDE, to Claude conversations on the web, desktop, or mobile apps, to Claude Cowork, or to other features that draw from usage credits. Interactive Claude Code and Claude chat continue to use the subscription usage limits as before. His $20 is for Claude Agent SDK usage, such as his own Python or TypeScript projects or the non-interactive `claude -p` command.